**FAQ for teams adopting mid-conversation system messages**

A mid-conversation system message is an entry with `"role": "system"` inside the `messages` array of a Claude Messages API request. The feature is stable on supported models, which include Claude Opus 5.6, Claude Opus 5.5, Claude Sonnet 5.6 and Claude Opus 4.8.

*Does it need a special content format?*
No. `content` accepts what a `user` or `assistant` turn accepts: a plain string or content blocks.

*When does the instruction start to count?*
It applies from the spot where the message sits in `messages` and carries forward from there.

*Should we empty the top-level `system` field?*
No. Keep using it for anything that describes the whole conversation, for example "You are a code review assistant. Be concise." Put an instruction in `messages` when it only matters later, as with "From now on, every suggestion must include explicit type annotations.", or when you want to add it while leaving the cached prefix valid.

*What if the two disagree?*
The message in `messages` takes precedence over the top-level `system` field for the turns after it. If several system messages conflict with each other, the later one prevails over the earlier ones.

*Do we get the cache savings just by appending?*
Only when prompt caching is on. Prompt caching lets a request reuse an already processed prefix, and it is opt-in. The request must contain a `cache_control` field, in the form of either automatic caching or an explicit breakpoint. Leave it out and nothing is stored, so each request is billed the regular input token price for the entire conversation, no matter where the instruction was placed.